Healthcare organizations must be able to evaluate AI before taking it into production and to monitor it on an ongoing basis, Epic's SVP of R&D Seth Hain told Anthropic. One way Epic supported this was by letting clinicians check AI output against the underlying record through links. That design appeared in Epic's early medical record summarization capability, which Hain said built confidence ahead of more agentic features.